**Q: In Claude Managed Agents, I assume the passwords and keys get handed to the agent so it can use them. Correct?**

A: That is mistaken. Claude Managed Agents, Anthropic's suite of APIs for building and deploying agents, keeps credentials in a separate vault, so the agent never sees them. Credentials here means passwords and access keys. The design has a second separation as well: the agent loop runs on a separate server from the sandbox, which is the isolated environment where the work happens. Anthropic described both arrangements, the vault for credentials and the separate server for the agent loop, in its September 28, 2026 post on its collaboration with NVIDIA.